How much does a declined request add to a quote? A freelancer pricing a grant-proposal editor on the Claude API wants a best and a worst case. She models a request of 20,000 uncached input tokens that Claude Opus 5.5 refuses before any output and that Claude Opus 4.8, the fallback model, answers in 1,000 tokens. She assumes the same input count on both models.

The retry costs the same in both cases. Its 20,000 input tokens at $5 per million come to $0.10, and its 1,000 output tokens at $25 per million come to $0.025.

Only the refusal differs. Unbilled, it is $0 and the total is $0.125 USD. Billed, it is 20,000 input tokens at $4 per million, or $0.08, and the total is $0.205 USD. Which case applies depends on `stop_details.category`, and the billed categories can change.